**When SPIRE rotates, I plan to overwrite the old key with the new one in our Anthropic issuer's inline JWKS in a single edit. Any problem?**

Yes, a single swap ignores the required order. For a federation issuer registered with an inline JSON Web Key Set (JWKS), rotation has two separate moments. First, add SPIRE's new signing key before workloads begin presenting JWT-SVIDs (SPIRE's signed identity tokens) signed with it. Second, remove the superseded key once the tokens it signed have expired. Both keys sit in the set between those steps.

The removal is a security matter: Anthropic trusts a stale inline key indefinitely. Repeat this at every SPIRE rotation, which by default follows `ca_ttl`, 24 hours.